A magazine fact-checker has one worry about AI reading assistants: that one will tell her a report backs up a sentence when it does not. She wants numbers showing whether a newer model made that error less often than the one before it.

Anthropic published such numbers for Claude 2.1 on December 6, 2023, in "Long context prompting for Claude 2.1." It reported a 30% reduction in incorrect answers compared with Claude 2.0. On the error she fears, Anthropic reported that Claude 2.1 had a 3-4x lower rate of mistakenly stating that a document supports a claim when it does not. Both figures are Anthropic's own, and the company attributed them to training Claude 2.1 on real-world, complex retrieval tasks, meaning tasks of finding information in documents.